**For the model list in Claude Desktop, can I just write "Sonnet 5" and let the app work out the rest? We're on Bedrock.**

No, write the exact model ID that your provider expects. In Claude Desktop on third-party (3P), the `inferenceModels` key lists the models that the picker offers, and the IDs differ by provider. On Amazon Bedrock the ID looks like `us.anthropic.claude-sonnet-5`:

```json
{
  "inferenceModels": ["us.anthropic.claude-sonnet-5"]
}
```

On Google Cloud's Agent Platform, the same model is written `claude-sonnet-5`. Keep the order of the list in mind when you add more models, because the first entry is the default model for new chats, tasks, and Code sessions.